**Why international filings get confirmed locally first**

Because filing obligations differ so widely from one country to another, no international entry should reach a compliance tracker until its type, cadence and fee have been checked with the local filing agent or registered office agent. Anthropic writes this as a standing instruction to Claude: international jurisdictions always go through the manual definition process that stores them in the `custom_jurisdictions` block. The instruction is part of the entity-compliance skill, found in the corporate-legal plugin of the claude-for-legal repository.